**Q: With OAuth, what does Claude send to my MCP server so that it knows who's asking? I'm new to this and the vocabulary is losing me.**

Claude sends an access token with every request. An OAuth access token is a temporary secret that identifies one person. Claude gets it after that person signs in through your identity provider, which is the service that manages your users' accounts. So when a staff member asks Claude to book a meeting room, the request to your MCP server carries that staff member's token, and the token tells the server who they are. Claude doesn't check the token. Your server has to verify on every request that your identity provider issued the token for that server.